**Absence signals an unverified address**

An app can't spot unverified addresses from a sign-in with Claude (a beta feature) by comparing against `false`, because the ID token never contains that value for verification. Only two outcomes exist: the claim is `true`, or it is left out. At the time of sign-in, a left-out claim has to be taken as meaning the address isn't verified. The claim that works this way is `email_verified`.